Picture a 3 KB block of text that shows up in fifty transcripts of an eval run. The hillclimb `report.html` for Claude Platform embeds it a single time and marks each use with `"\u0001S:<key>"`; when the report loads, `hc-adapt.js` resolves the marker to the stored text. Any string of 1 KB or more that recurs across transcripts gets this treatment. The table holding the stored copies is `strtab`, which exists in the report's embedded data and never in `state.json`.